To tell whether a tunnel's CA certificate is still in the trusted set, check whether it has an archive time. A certificate that remains in the set has null there, while an archived one shows the moment of archiving as an RFC 3339 datetime string. The Tunnels API of the Claude API, in research preview, reports this in the `archived_at` field of the `BetaTunnelCertificate` object.